A knitting pattern converter keeps giving stitch counts that are slightly off, and its author can't tell which line of the prompt misleads Claude Opus 5.6. She has been guessing and rewording at random.

A thinking summary shows her where the reasoning went. On the Claude Messages API, `display` is a key inside the `thinking` object, and the value `"summarized"` fills each thinking block with a readable summary of Claude's reasoning. It helps with debugging a prompt, and it can also be shown to users.

```python
client = anthropic.Anthropic()

response = client.messages.create(
    model="claude-opus-5-6",
    max_tokens=16000,
    thinking={"type": "adaptive", "display": "summarized"},
    messages=[{"role": "user", "content": "At 22 stitches per 10 cm, how many stitches make 45 cm?"}],
)

for block in response.content:
    match block.type:
        case "thinking":
            print(f"Thinking: {block.thinking}\n")
        case "text":
            print(f"Answer: {block.text}")
```

In Python, `block.thinking` holds the summary for blocks of type `"thinking"`, and `block.text` holds the answer for blocks of type `"text"`.